`BetaFallbackState` records which model took over after a refusal, so that later turns in the conversation skip the model that declined. It belongs to client-side fallback (beta), the refusal-retry middleware, in the Claude Python SDK. Create one per conversation and wrap every request of that conversation in `with state:`.

```python
from anthropic import Anthropic, BetaFallbackState, BetaRefusalFallbackMiddleware

client = Anthropic(
    middleware=[BetaRefusalFallbackMiddleware([{"model": "claude-opus-4-8"}])],
)
state = BetaFallbackState()

with state:
    response = client.beta.messages.create(
        model="claude-opus-5-5",
        max_tokens=1024,
        messages=[{"role": "user", "content": "How do I prevent buffer overflows in C?"}],
    )
print("Served by", response.model)
```